Adding an example and asking for uncertainty flags are two practices that improve a draft from Claude Cowork, such as an account brief. Drop an example you like into the working folder, the folder Claude reads from, and Claude matches its structure and voice. Add "flag anything you're not confident about" to the prompt, and you know where to look first when reviewing the draft.